**I'd like a scheduled job that calls `claude -p` and pushes a fresh project-artifact page with nobody at the keyboard. How far can automation go?**

Automation can handle part of it. A headless run such as `claude -p` can build and update the status pages of Anthropic's project-artifact plugin, but it cannot publish them. Publishing relies on Claude Code's `Artifact` tool, and headless runs don't have that tool. The publish step therefore has to happen in an interactive session, so a scheduled job can prepare the page while getting it onto claude.ai is done interactively.